**The two event-reading endpoints compared**

`/events` and `/events/stream` differ by one path segment in Claude Managed Agents, yet they behave in opposite ways:

```
GET /v1/sessions/{id}/events/stream
GET /v1/sessions/{id}/events
```

The first opens a long-lived connection that delivers Server-Sent Events (SSE) in real time, and the server sends periodic heartbeats so that it stays alive. The second is an ordinary paginated GET. It answers immediately with a page of events and does not act as a long-poll.